**Who gets `compliance_configuration_restricted` from the Claude Tag API, and on which calls?**

Two groups of organizations see this `403` when changing a Bundle through the Claude Tag API, which is in beta and available to Claude Enterprise organizations only.

The first group has a restricted compliance configuration, with zero data retention as one example. Every `POST` from such an organization gets the error, so replacing a Bundle's repositories or plugins fails even when the new list merely drops entries.

The second group uses a customer-managed encryption key (CMEK). For these organizations, `403` `compliance_configuration_restricted` is one of the responses that a request adding to a Bundle can receive. The others are `400` `cmek_operation_unsupported` and `400` `cmek_not_ruled_out`.